`/design-system` is a slash command in Anthropic's Design plugin (`anthropics/knowledge-work-plugins`) that audits, documents or extends a design system, covering its components, tokens and patterns. The audit form is run like this:

```
/design-system audit
```

It reviews the component library on three points: consistency, completeness and naming conventions. The output is a report with specific improvement recommendations. Standalone, the user describes the system, and with the Figma MCP connected the command can audit the component library there.